Quickchat AI, the Claude marketplace plugin for building and running a customer support AI Agent, involves an account step the first time it is connected. Its listing gives two options at that point: the user signs in to Quickchat, or creates a free account. The plugin builds the agent from the user's website and lets the user review and improve it within Claude.